**Vendors paid through bills in Zoho Books**

A vendor paid through bills does not show up in 1099 totals drawn from the Zoho Books connector, which lacks both a bill object and a vendor-payment list; only expenses count toward each payee. A business that uses bills is therefore told about the gap and asked for its Vendor Balances or Payments Made export. What the connector does offer is a vendor list from `list_contacts` with `contact_type=vendor`, carrying the 1099-eligible flag `track_1099` and the W-9 signal (`tax_id_type` or tax ID presence), plus `list_expenses` per `vendor_id`, summed by payment year. Anthropic's Small Business plugin sets this out in tax-season-organizer.